An analytics contractor must write a loader for a ski resort's guest-comment summaries, which another team produces with Claude in bulk. He asks two things: what the file looks like, and which API version shapes its contents.

Results from the Message Batches API arrive in `.jsonl` format. Every line is a valid JSON object of its own and describes a single request in the batch. It contains the request's `custom_id` and a `result`; a successful one has the form `{"type":"succeeded","message":{...}}`, where `message` holds fields such as `content`, `stop_reason` and `usage`. A saved copy can be parsed line by line in Python:

```python
import json

with open("results.jsonl") as f:
    for line in f:
        entry = json.loads(line)
        print(entry["custom_id"], entry["result"]["type"])
```

The results use the API version of the request that created the batch.